# Scheduled tasks in Claude Cowork: what they are and what they can reach

Work that repeats, such as a morning briefing or a Friday report, does not need a fresh request every time. Claude Cowork offers scheduled tasks on all paid plans (Pro, Max, Ultra, Team, and Enterprise). A person describes the job once, and Claude carries it out automatically on a recurring basis or on demand, returning a finished report, briefing, or summary with every run.

The mechanism is simple. At creation, Claude saves the prompt as the task's instructions, then runs those instructions at the cadence the person chose. Each scheduled task runs as a Cowork session of its own, and its results can be reviewed once ready, the same way as any other task.

A scheduled task has the same capabilities as a regular Cowork task. Connected tools, skills, and installed plugins are all available to it, so it can search Slack, query files, research the web, and generate reports. One limit applies: accounts linked in Personal Finance are not usable from a scheduled task.

Five kinds of work are common:

- **Daily briefings** summarize the past 24 hours of Slack messages, emails, or calendar events.
- **Weekly reports** compile data from Google Drive, spreadsheets, or connected tools into a formatted summary.
- **Recurring research** tracks topics, competitors, or industry news at regular intervals.
- **File organization** periodically sorts, cleans up, or processes files in a designated folder.
- **Team updates** turn information from project management tools into status updates or standup summaries.